**Q: The Claude API beta says my credential already exists. What counts as a duplicate, and can I tell which credential I collided with?**

The error code `credential_already_exists` means another credential of the Bundle, the object that holds the credentials, has the same `allowed_hosts` and `path_prefixes`. The Claude API beta reference lists it under HTTP status 409.

You can identify the other credential from the details object, `BetaCredentialAlreadyExistsErrorDetails`. Besides `error_code`, it has a `credential_id` string holding that credential's identifier, which starts with `apc_`. In this example the rest of the identifier is left out:

```json
{
  "credential_id": "apc_...",
  "error_code": "credential_already_exists"
}
```